The most experienced analyst at a commercial fishing supplier wrote a reorder procedure for the company's Claude-based purchasing tool. Since he understands it best, he offers to check it himself and mark it approved.

His procedure is an Agent Skill, and the create-and-review stage of the enterprise Skill lifecycle calls for separation of duties: authors should not be their own reviewers. The analyst's job is to follow Skill authoring best practices and to submit an evaluation suite of 3–5 representative queries. A different person carries out the security review using the review checklist, which includes reading all content in the Skill directory, running scripts in a sandboxed environment, and checking for hardcoded credentials and network calls. Both the security review and the evaluation suite are required before the reorder Skill is approved.